The API overview, the Models overview, the Claude Platform release notes and support are the four sources of help for migrating to the latest Claude models from previous versions. In that order, the first provides detailed specifications, the second provides performance comparisons, and the third covers API updates. Support is the one to contact for any issues that come up during the migration.